**I'm new to this. Can I just tell Claude in Slack to stop chiming in, or is there special syntax?**

Plain language works. With Claude Tag, you ask Claude in the channel you want to change. To make it wait for mentions:

```text
@Claude only respond in this channel when someone @-mentions you
```

To have it reply to untagged messages:

```text
@Claude respond to messages here even when nobody mentions you.
```

Claude confirms the change, which updates the channel's **How Claude participates** setting, the control for when Claude replies there. It declines in one situation: when an Owner or a Claude Tag admin has set **Channel member edits** to **Block**, Claude won't change the setting for anyone who asks in Slack.